**Q: I keep seeing "Skills" mentioned for the Claude API. What actually is one? A file, a setting, a kind of model?**

A Skill is a folder. It holds instructions, scripts, and resources that Claude loads dynamically to do better on a specialized task. Every Skill has one file at its core, named `SKILL.md`, which is a packaged set of instructions for that task. Scripts and other resources can sit in the folder alongside it.

You upload the Skill once and can then attach it to any `messages.create` call on the Claude API, so the instructions don't have to be rewritten for each request. Those calls also need the code execution tool turned on, because Skills on the API run inside that tool's container.